Where do `agent.id` and `agent.version` come from in a Claude Managed Agents program? Both are attributes of the agent object, which is versioned and can be reused across sessions. A minimal definition gives it a label such as `"Coding Assistant"`, a model such as `"claude-opus-5-6"`, and the `agent_toolset_20260401` toolset. The Python SDK method that takes these three values is `client.beta.agents.create`.

```python
toolset = {
    "type": "agent_toolset_20260401",
    "default_config": {"enabled": True, "permission_policy": {"type": "auto"}},
    "configs": [
        {"name": "web_fetch", "enabled": False},
        {"name": "web_search", "enabled": False},
    ],
}
agent = client.beta.agents.create(name="Coding Assistant", model="claude-opus-5-6", tools=[toolset])
```